Tidying a Windows workstation, a technician named Luis finds folders left over from reversing a Claude history restore for an executive assistant. She downloaded her transcripts and later signed out, so he assumes the folders are disposable.

They aren't yet. Folders moved out when undoing a Claude for M365 store swap contain a copy of the earlier store and the only copy of what she created during the swap: chats, skills, connector tokens and Claude's memory notes. For Outlook they also contain the learned writing style, draft preferences and scratchpad. Her downloaded transcripts don't back up the memory notes or those Outlook items.

Signing out deleted nothing in these folders, so Luis treats them as a secret. He deletes them only after she confirms that she no longer needs anything inside.